**Q: My agent keeps re-running a command to see whether new log lines showed up. Does the TypeScript Agent SDK have something event-driven instead?**

The built-in `Monitor` tool fits this. It runs a background source and delivers each event to Claude, which can then react without polling. Two kinds of source exist. With `command`, Monitor runs a script and emits one event per stdout line. With `ws`, it opens a WebSocket and emits one event per text frame.

```typescript
const input: MonitorInput = {
  description: "Watch the app log",
  timeout_ms: 300000,
  command: "tail -f app.log"
};
```

A call must provide exactly one of `command` or `ws`, never both and never neither. The `ws` source requires Claude Code v2.1.195 or later.